# FAQ for Claude Cowork Users: What Changed When Cowork and Chat Merged

**Did Cowork's abilities disappear?**
No. The new Claude experience folds Claude Cowork and chat into one entry point, and everything Cowork does is available from any conversation. Quick questions and larger jobs like reports or spreadsheets go in the same place, and Claude can decide which tool to use.

**How do I turn it on?**
Users have nothing to enable. The change is reaching accounts in stages, so two people on one plan may see it on different days. On Pro, Max, or Ultra, seeing "Chat" and "Cowork" in the message box means it hasn't arrived, and after it does there is no switching back. Team and Enterprise plans have it where Chat and Cowork unified is turned on.

**What comes with me?**
Chats, Cowork tasks, projects, settings, connectors, skills, artifacts, and files all move over. Existing tasks open as before and can be continued. On Enterprise, tasks that ran on your computer open read-only if an admin turns Cowork off for your role or organization.

**Where is my task list?**
Tasks and chats share one list, Recents. The model picker and the "Code" tab remain in their usual places.

**Does Claude use what it remembers about me?**
It applies memory from your chats to the tasks it works on for you.

**Do Projects still work?**
Projects, which keep files, instructions, and context together for related work, function in every conversation.

**Where do standing preferences go?**
Enter them under Instructions for Claude in Settings > Your Claude. In the older Settings layout, the path is Settings > Account.